Suspending a departed employee in the company directory, or marking them inactive, leaves them as a member of the Claude organization. Deletion in the directory is what causes Claude to remove the member. Since Claude-issued auth (beta, part of Enterprise-managed auth on Team and Enterprise plans) signs in current members to connectors, an admin should look at the member list in Claude and confirm the person is gone. This check is for organizations that use directory sync, known as SCIM.